**Counting tool calls and timing subagent runs in Claude Code**

How many tools a subagent called over its entire run, with `SubagentHandback` left out of the count, is exported by Claude Code as `total_tool_uses`. The length of the run in milliseconds is `duration_ms`. To separate background subagents from the rest, look at `is_async`, and to separate built-in agent types from others, look at `is_built_in`. All four values belong to the `claude_code.subagent_completed` OpenTelemetry event.